Late in a debugging session, Noor wants to blank out one junk entry in her game-testing agent's memory history straight from a terminal. She has started drafting a JSON payload and cannot work out what belongs in it.

No payload is needed. The curl example for Redact a Memory Version, a beta endpoint of the Claude API on Amazon Bedrock, is a POST without a request body, because the URL already names the memory store and the version (the history entry):

```bash
curl https://bedrock.$AWS_REGION.amazonaws.com/anthropic/v1/memory_stores/$MEMORY_STORE_ID/memory_versions/$MEMORY_VERSION_ID/redact \
    -X POST \
    -H 'anthropic-version: 2026-10-21' \
    -H 'anthropic-beta: managed-agents-2026-04-01' \
    --aws-sigv4 "aws:amz:$AWS_REGION:bedrock" \
    --user "$AWS_ACCESS_KEY_ID:$AWS_SECRET_ACCESS_KEY" \
    -H "x-amz-security-token: $AWS_SESSION_TOKEN"
```

Noor exports her region, her AWS credentials, a `memstore_...` value as `MEMORY_STORE_ID`, and a `memver_...` value as `MEMORY_VERSION_ID`, then runs the command. The `-X POST` flag sets the method, and `--aws-sigv4` signs the request for the `bedrock` service.